**Users of my Claude Fable 5.2 assistant can flip a "formal tone" switch mid-chat, and chats get long. How do I handle both without wrecking the thinking blocks?**

Neither case requires touching what you already sent. On Claude Fable 5.2, a `thinking` block stays valid only while the `system` prompt, `tools` and messages before it are unchanged, so rewriting `system` or deleting old turns yourself and then returning those blocks produces a 400 error.

For the tone switch, append a mid-conversation system message, which is a `role: "system"` message added to the conversation. Tool changes go the same way. Confirm first that your platform offers these messages. For length, trim context on the server side with compaction or context editing instead of cutting the `messages` array in your own code.